**Learning a bucket's recorded health after an event**

To see how a customer-owned storage bucket fared in Anthropic's most recent conclusive check, and when that check ran, read `status.healthy` and `status.last_checked_at`. They describe a past check and not the bucket at this moment. A Claude API organization webhook handler (beta) gets them in two steps. It first answers `external_storage.failed` or `external_storage.recovered` with `2xx`. Then, using an `org:admin` token or Admin API key and the `anthropic-beta: efs-2026-10-01` header, it places `data.id` in this path:

```http
GET /v1/organizations/external_storage/{external_storage_id}
```